Clearbit (`logo.clearbit.com`) is off-limits as a logo source in S&P Global's funding-digest skill, part of its partner-built plugin in anthropics/financial-services. The skill tells Claude not to use it, stating that it is deprecated and consistently fails. It also notes that external logo CDNs (content delivery networks), namely Brandfetch, logo.dev and Google Favicons, require API keys or are blocked by network restrictions. Claude is directed to build logos with a local pipeline instead.